A QA engineer named Tomasz is sketching an agent that has Claude click through a web app and fill in forms. His first design sends Claude's clicks and keystrokes to the browser and passes nothing back. He assumes Claude will know what each click did.

It won't. When Claude clicks a button or types text with computer tools, the interface changes, but Claude doesn't inherently know how. One click might navigate to a new page, while another opens a menu. Unless Claude can see what happened, it can't determine whether the action succeeded, and it can't plan its next move effectively.

Tomasz's design needs environment inspection, which means letting Claude observe the results of its actions. Computer use tools supply this by automatically returning a screenshot after each action, so Claude sees the new page or the open menu before deciding what to do.